**Skilljar certificates in Claude Academy**

A Skilljar certificate, earned on Anthropic's old course site anthropic.skilljar.com, becomes a completion badge in Claude Academy once the learner imports their Skilljar history. Each one is listed on the Your learning page with its original date, and it can be downloaded or shared from there. The old site closes in early December and stops offering certificate downloads at that point. Any certificate PDFs the learner wants from anthropic.skilljar.com have to be saved before it closes.